Two prototypes for a wine importer's sourcing assistant each work well alone. One researches producers online, and the other runs margin calculations in code. The developer pastes both tool lists into a single Claude API request, and the API rejects it.

The cause is a version mismatch. The research prototype uses web search and web fetch tools dated `_20260209` or later, while the calculator declares a code execution tool older than `code_execution_20260120`. Code execution is the server-side tool that lets Claude run code in a sandboxed container, and the Claude API does not accept its older versions alongside these web tool versions. The merged request needs `code_execution_20260120` or later:

```json
{
  "tools": [
    { "type": "web_search_20260318", "name": "web_search" },
    { "type": "web_fetch_20260318", "name": "web_fetch" },
    { "type": "code_execution_20260120", "name": "code_execution" }
  ]
}
```